The `--profile` flag and the `ANTHROPIC_PROFILE` variable can each select a named profile (a stored sign-in) for a single API command of the Claude Platform `ant` CLI. In the examples below, `other-ws` is used for listing models, and later commands that name no profile continue with the active one, such as `default`.

```bash
ant --profile other-ws models list
ANTHROPIC_PROFILE=other-ws ant models list
```